The Unavailable state of a Claude customer-managed encryption key (CMEK) has a way back. When the customer re-enables the key or restores Anthropic's access to it, the key returns to In use and access to the protected data comes back. The recovery has two limits. Retention periods weren't paused while the key was disabled, and requests that failed during that time aren't retried.